**The error "cannot be evaluated where sessions load it" in `claude plugin eval`**

Claude Code's `claude plugin eval` command, which scores a plugin against test cases, prints this refusal and exits with code 1 in one situation. The target is the name of a plugin installed from a marketplace that was added from a local path, and no session could currently load the plugin from there. The sentence following `no session could load it now.` states what failed.

```text
Error: formatter@my-marketplace cannot be evaluated where sessions load it: no session could load it now. Its marketplace is a folder whose catalog could not be read, or lists it no more. Check the marketplace with `claude plugin marketplace list`, or pass ./<dir> to evaluate a directory.
```